An audiobook publisher plans to push its back catalog through Claude on AWS to produce chapter synopses. The schedule works out to about 4 million tokens of input each minute, and the project manager asks whether Anthropic must sign off.

Anthropic's sign-off isn't needed at that level, but a quota increase is. Claude in Amazon Bedrock (`bedrock-mantle`) starts with a default quota of 2 million input tokens per minute (TPM), so the plan needs twice the default. Customers can request up to 5 million input TPM and 500,000 output TPM without additional Anthropic approval. The publisher's 4 million sits inside that range, provided the synopses stay within the output figure.

Token quotas aren't the only limit. AWS enforces requests-per-minute (RPM) limits on the Bedrock side, and changes to those go through AWS Support. The team should estimate its request count as well as its token volume.